Hannah's driver for a museum exhibit PC implements screenshots, left clicks and typing. Since she added one wrapper method to log each action, the model has been offered dragging and middle-clicking, which her backend can't do.

The cause is how the Anthropic Python SDK's beta computer toolset (`computer_toolset_20260801`) decides what to offer. Normally, a tool that a `BetaAbstractComputerToolset20260801` subclass doesn't override is sent to the API as `enabled: false`. Her wrapper overrides `execute(context, name, input)`, the hook that runs around every call, and overriding it marks every tool as served. The model is then offered all of them. She needs to turn off the ones she doesn't serve in `configs`:

```py
desktop = MyDesktop(
    backend,
    confirm=confirm,  # approval callback, required while type is enabled
    configs={
        "left_click_drag": {"enabled": False},
        "middle_click": {"enabled": False},
        # one entry for each other tool the driver doesn't serve
    },
)
```